Rating a setting automatically requires something to measure it against. In Security posture, the claude.ai page that reviews Claude settings against Anthropic's recommendations, an automatic control like `sso_enabled` has that target, so its check settles the result whenever no person's attestation is in effect. An information-only control like `allowed_invite_domains` lacks a target and therefore goes unrated. The two values that the check compares are named `current_value`, for the present setting, and `desired_state`, for the recommendation.